An orchestrator in Claude Managed Agents is the process that reads a session's SSE stream and executes custom tool calls on the host. It is a client, not a server. `agent.custom_tool_use` events arrive on the stream it already holds open with its Anthropic API key, and `user.custom_tool_result` events go back through `events.send()` under that same key. Handling tools this way exposes no public endpoint, and nothing unauthenticated is listening.